A restricted runner pool is an environment for Claude Tag, the feature that puts Claude in Slack, that only some members may use. An organization owner chooses it in claude.ai. When the stored environment is a restricted runner pool, a Claude Tag API request that clears it by sending `null` returns `400`. The Claude Tag API is in beta, and access is limited to Claude Enterprise organizations.